A parser for restaurant menus has an old trick: it ends the conversation with a reply already begun in Claude's voice, a lone `{`, so the model continues in JSON. On Claude Haiku 4.5 the trick works, but reasoning vanishes although thinking was requested. On Claude Sonnet 4.6 the request is rejected.

That final `assistant` message is called prefill:

```json
{"role": "assistant", "content": "{"}
```

In the Claude API, Claude 4.6 and later models and Claude Mythos Preview reject prefill. Other models, such as Claude Haiku 4.5 and Claude Opus 4.5, do serve a prefilled request, but with thinking off.

To keep reasoning, the parser should remove the final `assistant` message. For JSON output, `output_config.format` works together with thinking, and the text block then holds only the JSON.